The Legal Skill Design Framework checks are what `/skills-qa` exists to run in the Legal Builder Hub plugin of Anthropic's claude-for-legal repository. They consist of nine design parameters, three legal failure modes and a trust-surface check. The plugin's `customize` skill states that turning them off defeats the point, so it tells Claude to flag guardrail degradation and, when a user wants lower strictness, to recommend the middle band rather than disabling the check.